A developer can run the code that Claude writes in a sandboxed container with security restrictions, such as blocked network egress. Tools that depend on external resources then call for a protocol that runs those tool calls outside the sandbox. To Claude, the setup looks the same as client-side direct execution, where the application runs the code locally with no sandbox. This way of hosting programmatic tool calling on one's own infrastructure is self-managed sandboxed execution.